Ngozi maintains a community SDK for the Model Context Protocol (MCP). She had seen several projects pass tracing information along with tool calls, and she wondered why a formal proposal was needed for something already in use.

MCP proposal SEP-414 (created 2025-04-25) answers that. Carrying OpenTelemetry trace context in `_meta` was documented elsewhere, but not as an MCP specification. Writing it down there enables existing and new implementations to interoperate. It also heads off differing interpretations, such as a namespaced `io.modelcontextprotocol.traceparent` key, which will break traces and log correlation. And it lets dependent SEPs be completed, along with SDKs inside and outside the MCP organization, such as Logfire and ToolHive.

For her SDK, Ngozi should use the plain keys `traceparent`, `tracestate` and `baggage` in `_meta`, checked against the current MCP specification.